**Worked example: asking a finetuned "JSON Mode" model a question**

The Claude Cookbook tutorial "Finetuning Claude 3 Haiku on Bedrock" (August 19, 2024) uses the `boto3` Python library, installed with `%pip install boto3`, to customize Claude on Amazon Bedrock. It prepares a JSONL dataset, uploads it to S3, launches a finetuning job, and finally hosts the model with Provisioned Throughput and invokes it. Its sample training data, `datasets/json_mode_dataset.jsonl`, is meant to teach a model to respond to all questions with JSON. This example picks up at the last step, with the model already hosted.

Start by building the request body. It is a JSON string with four fields: `anthropic_version`, `max_tokens`, `system` and `messages`.

```python
import json
import boto3

provisioned_throughput_arn = "YOUR_PROVISIONED_THROUGHPUT_ARN"
bedrock_runtime = boto3.client(service_name="bedrock-runtime")

body = json.dumps(
    {
        "anthropic_version": "bedrock-2023-05-31",
        "max_tokens": 1000,
        "system": "JSON Mode: Enabled",
        "messages": [
            {
                "role": "user",
                "content": [{"type": "text", "text": "What is a large language model?"}],
            }
        ],
    }
)
```

The user message's content is a list holding one text block, and the system prompt reads "JSON Mode: Enabled".

Next, send the request through the `bedrock-runtime` client, identifying the model by its Provisioned Throughput ARN:

```python
response = bedrock_runtime.invoke_model(modelId=provisioned_throughput_arn, body=body)
```

Finally, unpack the reply. The response body is read, decoded as UTF-8 and parsed as JSON, and the model's text is the `text` field of the first item in `content`:

```python
body = json.loads(response["body"].read().decode("utf-8"))
print(body["content"][0]["text"])
```